**Two checkpoints: locating a failure in SPIRE federation with the Claude API**

A SPIRE workload gets Claude API access in two hops. SPIRE Agent first issues a JWT-SVID, a signed token naming the workload's SPIFFE ID. Anthropic's Workload Identity Federation then exchanges that token for an access token. Testing the hops in order shows which side needs attention.

**Checkpoint 1: SPIRE Agent, before any SDK work.** Run `spire-agent api fetch jwt` directly and compare the token's claims with what your federation rule expects.

If the agent says `no identity issued`, look at where you ran the command. The Workload API attests the process making the call, and an unattested host shell is the most frequent reason this step fails. The fix depends on the registration entry:

- *Kubernetes:* use a pod that meets the entry's selectors and mounts the agent socket, for instance by way of `kubectl exec`.
- *VM or bare metal:* act as the user or process described by the entry's `unix:` selectors.

**Checkpoint 2: the exchange.** After the claims line up with the rule, run the SDK sample. Success produces an `access_token` whose value starts with `sk-ant-oat01-`.

A refusal may arrive as `401` `authentication_error` with only `Authentication failed` for a message. The response is opaque and won't tell you why. Open `https://platform.claude.com/keys/workload-identity?tab=history`, the authentication history page in the Claude Console, and read the deny reason there. Among SPIRE-side causes, the leading one is that the `jwt_issuer` setting on SPIRE Server differs from the URL registered as the federation issuer, so put those two strings side by side first.